The invoice-chase skill is part of Anthropic's Small Business plugin, which is published in the GitHub repository anthropics/knowledge-work-plugins. It matches the tone of each overdue-invoice reminder email to the payment history of the customer who receives it. The scoring logic and the email tone guidelines for this are kept in a reference file, `small-business/skills/invoice-chase/reference/tone-matching.md`. That file defines three customer scores and pairs each one with a tone: Gentle, Neutral or Firm.